**Context-aware prompt hooks**

Context-aware prompt hooks, in the advanced reference of plugin-dev's hook-development skill, are Claude Code hooks that base decisions on the transcript and session context. According to the reference, the LLM can read the transcript file, whose location the prompt gives as `$TRANSCRIPT_PATH`. The example is a `Stop` hook with matcher `"*"` that asks four questions and allows 'approve' only when everything is complete.

```json
{
  "Stop": [
    {
      "matcher": "*",
      "hooks": [
        {
          "type": "prompt",
          "prompt": "Review the full transcript at $TRANSCRIPT_PATH. Check: 1) Were tests run after code changes? 2) Did the build succeed? 3) Were all user questions answered? 4) Is there any unfinished work? Return 'approve' only if everything is complete."
        }
      ]
    }
  ]
}
```